**After each deploy we'd like to attach the new workspace to our OpenTelemetry destination and run a test against it. What credential does that pipeline need for the Admin API?**

Give it an access token with the `org:admin` scope. Both steps are sensitive actions in a Claude Console organization, the test included. All of these destination requests under `/v1/organizations` are sensitive:

```
POST        /telemetry_destinations
POST|DELETE /telemetry_destinations/{destination_id}
POST|DELETE /telemetry_destinations/{destination_id}/workspaces/{workspace_id}
POST        /telemetry_destinations/{destination_id}/test
```

They add a destination, change or delete it, add or remove a workspace on it, and test it.

By default, no API key can send them. Even with **Allow API keys to perform sensitive actions** on, a Console Admin API key can't add, change or delete a destination, or change which workspaces it covers.